**Q: I'm new here and adding my first public function to the Anthropic SDK for Rust. How am I supposed to document it?**

A: The CLAUDE.md of anthropics/anthropic-sdk-rust expects public items to have a doc comment, and it gives three conventions. The first line of the comment has to stand alone, because an editor's hover shows it first. An `# Errors` section names what can go wrong. Links to other items are written with brackets around a backticked name, so that rustdoc checks them:

```rust
/// [`Type`]
```

For your function, that means a self-contained opening sentence, a list of failure cases under `# Errors`, and checked links for any types you mention.